**Who counts as the data processor if we reach Claude through Google Cloud? I've heard two different answers.**

Both answers can be right, because Google Cloud has two offerings. With Claude Models on Google Cloud (Anthropic managed), Anthropic processes the data. With Claude Models on Google Cloud (Google managed), the cloud provider does.

The same kind of split appears elsewhere. Anthropic is the processor for the first-party Claude API at `api.anthropic.com`, for Claude Platform on AWS, and for Claude in Microsoft Foundry. Amazon Bedrock falls on the other side, with the cloud provider as processor. If you are on Bedrock or the Google managed offering, look up the equivalent controls in that platform's own data retention and compliance documentation.